A purchased seat in a Claude Enterprise organization goes back into the pool when the member occupying it is removed. An Admin API key with `write:members` can trigger that for ordinary members, but not for anyone whose role is `owner`, `membership_admin` or `primary_owner`, and not when SCIM manages membership, where the request returns 400. A completed removal is confirmed with the JSON below. The endpoint is `DELETE /v1/organizations/users/{user_id}`, or `client.organization.users.remove(user_id)` in the Anthropic Python SDK.

```json
{
  "type": "user_deleted",
  "id": "user_01AbCdEfGhIjKlMnOpQrSt"
}
```